# Review notes on a draft custom skill: `team-helper`

A colleague on a Team plan submitted this custom skill for Claude, intending to publish it to the organization. A custom skill is a folder whose `SKILL.md` instructions Claude loads when a task matches the skill's description.

```
team-helper/
├── SKILL.md
└── scripts/
```

The draft's description reads "Helps the team with things." Its instructions cover monthly reports, a review checklist and issue filing, and `scripts/` holds code for adding report headings.

**1. Split it.** These are three workflows, so make three skills. Several focused skills combine better than one large one, and Claude can use more than one skill in a conversation.

**2. Rewrite the description.** Claude reads it before deciding whether to load the skill. Each new skill's description should say when it applies and use the words of a real request, such as "monthly report".

**3. Reconsider the script.** Start from Markdown instructions and bring in a script only where a step needs code. If the headings can be stated as an instruction, state them.

**4. Show the expected output.** The draft has no examples. Add sample inputs with their outputs so that Claude can match them.

**5. Keep it reviewable.** On Team and Enterprise plans, you open a skill from your skills list and use **Share** or **Publish to org**, the same controls a plugin has. The people who receive it should be able to read what it does, so both instructions and scripts need to stay plain enough to review.